**What the model receives from a PDF**

For each page of a PDF, an active Claude model such as `claude-opus-5-6` gets two things together: a picture of the page and the text pulled from it. A ten-page report thus arrives as ten page images, each accompanied by its extracted text. You send only the PDF, and the system performs both the image conversion and the text extraction as the first step of the Claude API's PDF support.